Monitoring at an escape-room booking service watches for failed attempts to start its agents. The developer is about to remove two obsolete agents, archiving one and deleting the other, and assumes the monitor will confirm that their recurring jobs have died.

It will stay silent. Both jobs are scheduled deployments in Claude Managed Agents (beta), which start sessions on a cron schedule and normally log each attempt as a deployment run. Losing the agent archives the deployment without writing such a record. With the archived agent, the deployment is archived in the same operation. With the deleted agent, it happens later, when the next scheduled trigger finds the agent missing. Archive is terminal in both cases. To get confirmation, the monitor should listen for the deployment lifecycle webhook events, listed as Deployment events.